A museum's audio-guide script writer is being pointed at Claude through the museum's Google Cloud project. The developer upgrades the Anthropic SDK to its newest major version, and a few requests written long ago now come back rejected.

The API version is a likely cause. The SDK clients for Claude Models on Google Cloud (Anthropic managed), the Anthropic-operated Claude API reached with Google credentials, are in beta, and the latest release of each SDK is the one to use. The newest major versions send API version `2026-10-21`. That version refuses some requests that older code sends, so a call carried over unchanged may fail after the upgrade.

The practical route is to stay on the latest release, run every existing request against it, and migrate those that `2026-10-21` rejects before the new guide scripts go into production.